A game modder leaves stray notes files and a homemade folder at the top of his Windows user directory. He wants to know what a sandboxed tool can see there, and whether it can reach the sandbox's own records.

In Anthropic Sandbox Runtime (srt), whose Windows support is alpha, the profile read grant decides which parts of the profile sandboxed commands may read. Of the files directly in the profile directory, every one except `.npmrc` and `.gitconfig` is excluded. A directory that srt's list does not name is not denied, just not granted.

Two further locations are protected paths, never granted and explicitly denied to the sandbox group: `%LOCALAPPDATA%\Packages`, which holds packaged applications' data, and the library's own state directory, `%LOCALAPPDATA%\sandbox-runtime`. The library's CA key is not in the profile at all; it is in `%ProgramData%\sandbox-runtime`.